**Key management page options for a CMEK key**

The Key management page of the Google Cloud console is where a Cloud KMS key for Anthropic's customer-managed encryption keys (CMEK) is created. Open or create a key ring, click **Create key**, enter a name, and select:

- **Protection level:** HSM
- **Key material:** Generated key
- **Purpose:** Symmetric encrypt/decrypt
- **Algorithm:** Google symmetric key

Next, click **Additional settings**, then **Add label**. Enter `anthropic-org-<ORGANIZATION_UUID>`, using the lowercase Anthropic organization ID, as **Key 1** and `true` as **Value 1**. Click **Create** to finish.